**A US business asking for a separate Claude billing address**

Consider a US company whose payment method carries one address while its primary business location is another. To have its Claude billing address differ from the payment method address, the company contacts Anthropic's Support team and verifies that primary location. As a US customer, it can do so with state of incorporation, business license, or tax ID documentation.